**Getting the library for calling Claude through AWS from Python**

A student building a flashcard generator has signed in to his AWS account from the terminal. He is about to write the web requests to Claude by hand and wonders whether a ready-made library exists.

One does. Anthropic's Python SDK is Anthropic's library for calling Claude from code, and it can be installed with Amazon Bedrock support. For Claude in Amazon Bedrock, he runs:

```bash
pip install -U "anthropic[bedrock]"
```

The package name includes `[bedrock]`, and the whole name sits inside quotation marks. The setup calls for Python 3.10 or later.

After installing, his file can import the client for bedrock-mantle, one of the two endpoints (web addresses) Amazon Bedrock offers for reaching Claude:

```python
from anthropic import AnthropicBedrockMantle
```

He doesn't need an Anthropic API key, and the usage goes on his AWS bill.